Four kinds of statistic must pass unaltered into the synthesis that the Clinical Trial Forecast skill maintains for each report section: n/N values, means, standard deviations and confidence intervals. The agent that writes the synthesis is also barred from making up facts. Both requirements are written into `clinical-trial-forecast/prompts/integrator.md`, the skill's integrator prompt, found in the GitHub repository anthropics/life-sciences from Anthropic.